Sofia's accounting tool asks Claude to return invoice data in a fixed shape. In some calls she describes the shape as a hand-written dictionary, and in others she passes a Python class named `Order`. Upgrading the Anthropic Python SDK from `0.x` to v1, she needs to know which calls change.

Only the dictionary calls do. In v1, a schema dict passed as `output_format={...}` on any message method or helper must become `output_config={"format": {...}}`. Helpers keep `output_format=Model` when the value is a class.

```python
# Schema dict, before (0.x)
client.messages.create(..., output_format={...})

# Schema dict, after (v1)
client.messages.create(..., output_config={"format": {...}})

# Class passed to a helper, unchanged in v1
with client.messages.stream(..., output_format=Order) as stream:
    order = stream.get_final_message().parsed_output
```

Sofia searches for `output_format=`, rewrites every match whose value is a dict, including matches on helpers, and leaves the class-based helper calls alone.